Three Zoom Cloud Recording endpoints depart from the usual scope pattern in the Zoom plugin's granular scopes reference (Anthropic's knowledge-work-plugins repository). Getting a meeting transcript and deleting a meeting or webinar transcript have no `:master` variant, while listing an account's recordings has no unsuffixed base scope. The remaining endpoints, which are the majority, each come in three versions: the base granular OAuth scope, the same name ending in `:admin`, and the same name ending in `:master`. All of these scope names start with the prefix `cloud_recording`.